# Decision guide: will organization sync accept this plugin source?

A plugin marketplace lists plugins and the location, or source, of each one. When a Team or Enterprise organization syncs a marketplace repository through **Organization settings** on claude.ai, each source is checked against rules about host and visibility. Work through these questions for every plugin stored outside the marketplace repository.

**Is the source a private repository on github.com?**
It qualifies when it has the same owner as the marketplace repository. One further condition applies if that owner is a personal GitHub account and you add the marketplace on or after December 10, 2026: the source must also be in the marketplace repository itself.

**Is it private on your organization's GitHub Enterprise host?**
It qualifies when the GitHub Enterprise App is installed on that repository.

**Is it private on GitLab?**
It must be a `url` or `git-subdir` source on the same GitLab host as the marketplace repository. On gitlab.com, sharing the host isn't enough. The source also has to sit under the same top-level group or user namespace as the marketplace repository. GitLab sync relies on a GitLab configuration, which is in public beta.

**None of the above?**
Then the source has to be a public repository on github.com, gitlab.com, or bitbucket.org. Organization sync fetches these without credentials.

**Is it on some other host?**
Organization sync rejects sources on hosts that these rules don't cover.

For a private plugin that fits none of the cases, move its folder into the marketplace repository and reference it with a relative path that starts with `./`.